**Our own plugin has no name in the dashboard**

Sanjay set up Claude Code telemetry for a robotics startup. In his backend, some plugins show up clearly labeled, while the one his colleagues wrote and published in the company's marketplace is anonymous. He assumed an in-house plugin would be the easiest to identify.

Claude Code does this by default. Plugins from official-tier marketplaces report their plugin name and marketplace name to the OpenTelemetry backend verbatim. For other plugins that aren't built in, plugin and skill events redact or omit the `plugin.name` and `marketplace.name` attributes. Plugins from the organization's own marketplace fall in that second group.

To see real names on `plugin_loaded`, `plugin_installed`, and `skill_activated`, Sanjay sets the environment variable `OTEL_LOG_TOOL_DETAILS` to `1` on the machines that export telemetry.